Anthropic's safeguards systems retain data for a Workspace, and the destination of that data is reported through three nested attributes called `external`, `internal` and `none`. If the destination was changed recently, the change may not be in effect yet. With the Anthropic Terraform provider, this information comes from the `anthropic_beta_workspaces` data source once `efs-2026-10-01` is in `betas`, under the read-only attribute `items.inference_data_privacy.safeguards_storage`.